**Listing and calling a server's tools from a terminal**

A developer preparing an MCP server for Claude can see its advertised tools, or call one, from a terminal. Start the server first, then use its URL in place of the example address:

```bash
npx @modelcontextprotocol/inspector --cli http://localhost:3000/mcp --transport http --method tools/list
```

The `tools/list` method prints the advertised tools. Invoking a tool takes `--method tools/call` together with `--tool-name` and `--tool-arg`. Both operations belong to the command-line mode of the MCP Inspector.